A security engineer tightens Claude Code's MCP policy. She removes a company-supplied wiki server from the allowlist and locks customization so that users can't add servers outside plugins. The wiki server still loads on every machine.

That server comes from `managedMcpServers`, the managed setting (Claude Code v2.1.259 or later) through which an organization provides remote servers, and neither change affects it. Provided servers skip the `allowedMcpServers` check, so being absent from the allowlist doesn't matter. They also keep loading when `strictPluginOnlyCustomization` has `mcp` in its list and locks that surface.

The control that works is the denylist. She adds a `deniedMcpServers` entry matching the wiki server. Claude Code honors such an entry in managed settings or in user settings, so an administrator can block a provided server through policy and an individual can block it in their own settings.